The compromised MCP tunnel response is the follow-up to the "This is a beta tunnel" leak steps for a research preview tunnel in claude.ai when a private key, cluster, or host could be exposed. It also covers an Owner's account that could be exposed. Follow only the first case that applies. If none of those three could be exposed but an Owner's account could be, secure the account and check each tunnel.